ZDR, short for zero data retention, is available to async tools on the Claude Messages API under two qualifications. Restrictions apply to Covered Models, and message threads aren't ZDR eligible. Async tools, which let an application report a slow tool call as running and send its outcome later, store nothing of their own when no message thread is involved. On a thread, the thread's own retention governs the entire conversation, and that includes calls whose final result hasn't been sent yet.